**Tool use or thinking block mismatch (Claude Code)**

Claude Code shows this family of 400 errors when the conversation history reaches the Claude API in an inconsistent state:

```text
API Error: 400 due to tool use concurrency issues. Run /rewind to recover the conversation.
API Error: 400 orphaned tool_result in conversation history. Run /rewind to recover the conversation.
API Error: 400 duplicate tool_use ID in conversation history. Run /rewind to recover the conversation.
API Error: 400 ... unexpected `tool_use_id` found in `tool_result` blocks
API Error: 400 ... thinking blocks ... cannot be modified
```

The five wordings share one meaning. The order of `tool_use`, `tool_result` and `thinking` blocks in the history has stopped matching what the API expects.